**Group by** is a control on the Claude Console's Cost and Usage pages; setting it to **User** shows each person's usage. Grouping this way requires a role that can see every member and workspace, such as Admin. Usage that isn't tied to a person, a service account's for example, is listed as **No user**.